Zero data retention for Claude Code affects which products an organization can include when it reviews its teams' use of Claude. With that setting in place, Claude Code is left out of coverage, while chat and Cowork can still be included. The restriction applies to smart reports, the Claude Enterprise feature showing what a team gets done with Claude and what the work costs.